**`group.actor` and its `deleted` flag in the Claude for Government Analytics API**

`group.actor` identifies the member in a row from the Claude for Government Analytics API (beta) when the request uses `group_by[]=actor`. Its `deleted` field becomes `true` once the member is deactivated or moved to another organization. After a move, `name` and `email_address` are `null`, while `user_id` stays in the row. A current member looks like this:

```json
"actor": {
  "type": "user_actor",
  "user_id": "usr_00000000-0000-0000-0000-000000000000",
  "name": "Carol Demo",
  "email_address": "carol@agency.example.com",
  "deleted": false
}
```